**Watching the schema change during a rollback**

In a rollback or an upgrade of self-hosted Claude Managed Agents on Kubernetes, the period while `helm upgrade` waits is the time to see what the database migration is doing, since its output can be gone after retries end. Put the server Deployment's name in the shell variable `$server` first. In that terminal, `kubectl -n cma-server logs job/$server-migrate` prints the migration's output, and `kubectl -n cma-server get job $server-migrate` tells you the status of the work. Both commands target the migration's Job, whose name is the Deployment's name followed by `-migrate`.